A ticket in the backlog of a real-estate listing writer reads: "Stop hand-picking how many tokens Claude reasons for." The service calls Claude Opus 4.6 with this value, and the team plans a later move to Claude 4.7:

```python
thinking={"type": "enabled", "budget_tokens": 12000}
```

This is extended thinking, which is deprecated on Claude Opus 4.6 and rejected with a 400 error by Claude 4.7 and later. Its recommended replacement is adaptive thinking, and the move has three parts. Remove `budget_tokens`, set the type to `"adaptive"`, and pick an effort level, the control for depth and cost.

```python
thinking={"type": "adaptive"}
```

The edit is small, but some behavior changes with the migration. The team should go through Anthropic's extended thinking migration steps, which list those changes, before treating the ticket as closed.